**Who stopped the call? Categories in Claude Code's safety event**

Claude Code v2.1.307 through v2.1.311 exported an OpenTelemetry event named `claude_code.safety_event`. Versions 2.1.312 and later don't send it. A session on the older versions stops at its next feature-flag refresh, although one that doesn't fetch flags (such as on Amazon Bedrock, Google Cloud's Agent Platform, or Microsoft Foundry) can keep sending it. Each record has a `category` naming the check or outcome, and each category has an attribute holding the detail.

*Rules.* A deny or ask rule from managed settings produces `"managed_policy"`. A deny or ask permission rule outside managed settings produces `"permission_rule"`. For both, read `rule_source`.

*The auto mode classifier.* When the classifier blocked the call, the category is `"auto_mode_block"`, detailed in `classifier_category`, an attribute that needs `OTEL_LOG_TOOL_DETAILS=1`. When no usable verdict existed, for instance after a failed request, the category is `"auto_mode_no_verdict"`, detailed in `reason_code`.

*Hooks.* The value `"hook"` marks a hook such as `PreToolUse` or `PermissionRequest`, with `hook_event` and `reason_code` as detail. The value `"hook_review"` is for a hook that blocked a call's result or the end of a turn, and only `hook_event` is its detail attribute.

*Built-in checks.* A built-in safety check, such as the one for Read, Edit, or Write outside the working directories, is `"safety_check"` and names itself in `circuit_breaker`. `"static_analysis"` concerns how a Bash or Monitor command is written, for example one too complex to analyze. `"sandbox_override"` is the prompt to run a command outside the sandbox, and `"other"` catches refusals that no other value describes. Those three use `reason_code`.

On current versions, refused tool calls are tracked through the `tool_decision` event.